To make a Claude Code hook fire on certain arguments and not on every call of a tool, give the handler an `if` value written in permission rule syntax. Shell commands can be narrowed this way for `Bash`, `PowerShell` and `Monitor`, as in `Bash(git *)`. File paths are what gets matched for `Read`, `Edit`, `Write` and `NotebookEdit`, while `Grep` and `Glob` are filtered on their `pattern` argument. Tools outside those three groups take no parenthesized pattern: `if` holds just the full tool name, and the hook's script has to check the input itself.

```json
"if": "Edit(*.ts)"
```